How should a sync job tell "no sessions today" from "cannot read them right now"? A developer at a vending-machine telemetry firm asks this while writing code that copies Claude session transcripts from employees' laptops into an archive.

The job uses the Compliance API, and the firm runs Claude Enterprise with customer-managed encryption keys (CMEK). Local session transcripts, those from sessions on users' machines, are encrypted with the firm's key. When that key cannot be used, the two halves of the job behave differently. Session metadata is still listed, while the messages endpoint returns 503 Service Unavailable instead of transcript content.

A successful listing therefore says nothing about whether transcripts are readable. The job should record a 503 from the messages endpoint as a failed fetch, not as an empty session, and the state of the key is something to check.